An editor on a research desk opens a report on a stock the firm has never covered. Its front page says "Company Update" above the headline "Strong Q4 Results". Both are wrong under the quality checklist in the initiating-coverage skill, found in the equity-research plugin of Anthropic's anthropics/financial-services repository. Page 1 of an initiation report must carry the header "INITIATING COVERAGE", and the checklist names "Company Update" as what not to use. The title must be thesis-focused, stating the investment argument, rather than event-driven; "Strong Q4 Results" is the checklist's own example of an event-driven title. The editor should also look for the rating box on page 1, which must show six items: rating, price, target price, 52-week range, market cap and EV (enterprise value).